On her first day with Tres Finance, a newly hired crypto accountant tells Claude to "sync my wallets", but nobody has added any wallets yet. The `tres-data-collection-commit` skill in the TRES Finance plugin for Claude Code handles this by stopping. A commit collects on-chain data only for wallets already onboarded, so with none there is nothing to collect. The `internalAccount` query, which lists wallets, returns `totalCount: 0`. Claude then tells her that wallets must be added first, points her to the `tres-wallets-upload` skill, and goes no further.

A second condition also ends the flow early. The skill checks authentication with the `get_viewer` tool, and if that call fails, Claude says that the TRES MCP is not connected and stops.